**How do I get a Claude for Legal plugin into Claude Cowork?**

Open the Cowork tab and click Customize in the left sidebar. From there you have two routes. You can click Browse plugins and install the ones you want, or you can upload a custom plugin file, which is any plugin directory zipped up. The plugins come from the GitHub repository anthropics/claude-for-legal.

Once a plugin is installed, its skills fire automatically when they are relevant, and its slash commands are available by typing `/`. Scheduled agents run on the cadence set in their frontmatter.